A production scheduler sees three rows that failed to line up with other records. One has a part number spelled differently, one seems to have no counterpart, and one falls outside the expected dates. He asks whether they should be handled alike.

The consolidated dataset contract in the claude-for-manufacturing plugin (anthropics/claude-plugins-official) separates them. A `join_status` of `proposed_normalization` marks a row that matches only once a proposed fix is approved. Until that yes, it is not joined: no total treats it as matched, and any figure that would use it is shown as provisional, with both spellings and the pending fix. On approval it becomes `normalized`.

A row that is `unmatched` with `mismatch_class` 1 is an orphan, and the consuming skill names it in its output. A row in class 7 is a date-window mismatch and is not an orphan.